**Q: I'm an Admin in our Claude org, and I've heard that still isn't enough to finish setting up Claude Tag. True?**

That's true. Setup for Claude Tag, which is @Claude living in your Slack channels, is done at claude.ai/admin-settings/claude-tag, and only someone with the Owner role in the Claude organization can complete it. An Admin can view the setup but cannot finish it. If you're preparing Anthropic's On-Call Kit, find out who holds the Owner role and send them the request. The kit's TAG-SETUP.md includes a message written for that person, with blanks for your channel, tools, repo URL and spend amount.